How can a service outside the building talk to a machine inside it if nothing is allowed in? A developer at a public aquarium asked exactly this. Salinity and temperature readings for the exhibits come from a Model Context Protocol (MCP) server on the internal network, and she wants Claude to summarize them for the husbandry staff each morning.

The answer is an MCP tunnel, a path from Claude to a private MCP server. What matters is the direction in which the connections begin. They start inside the aquarium's network, so the firewall doesn't need any inbound rules. On Claude Platform, where she would build the summary with the Messages API or Managed Agents, MCP tunnels are in research preview and she has to request access. They are also available in Claude Enterprise for members who work in claude.ai, with access through the Anthropic account team.